Developers who want to give Claude tools on Vertex AI can study tool functions and tool schemas, how to handle message blocks, and how to send tool results. Further lessons treat multi-turn conversations with tools, the use of multiple tools, tools for structured data, and three named tools: the batch tool, the text edit tool and the web search tool. Claude Academy gathers this material in "Tool use with Claude", a module of its course "Claude with Google Cloud's Vertex AI".